The customer-escalation skill, part of Anthropic's customer-support plugin in the GitHub repository anthropics/knowledge-work-plugins, packages support issues into briefs for engineering, product or leadership. It also covers the reverse step, noting that "Not every escalation stays escalated." It lists four triggers for de-escalating: the root cause is found and turns out to be something support can resolve, a workaround is found that unblocks the customer, the issue resolves itself, or new information changes the severity assessment.